# Worked Example: What Prompt Caching Saves in a 50-Turn Claude Fable 5.1 Chat

Suppose a tutoring app places the same 200,000-token course reader at the start of all 50 requests in a conversation with Claude Fable 5.1. Prompt caching bills the first storage of that text as a *cache write* and each reuse as a *cache read*. The sums below cover the reader only and assume every later turn hits the cache.

**Rates on Claude Fable 5.1, per million tokens (MTok):** input $10, output $50, 5-minute cache write $12.50, 1-hour cache write $20, cache read $0.25.

| Approach | Calculation | Total |
| :-- | :-- | :-- |
| No caching | 50 × 0.2 MTok × $10 | $100.00 |
| 5-minute write | 0.2 × $12.50 + 49 × 0.2 × $0.25 | $4.95 |
| 1-hour write | 0.2 × $20 + 49 × 0.2 × $0.25 | $6.45 |

One read of the reader costs $0.05, while one 5-minute write costs $2.50, as much as fifty reads. Keeping the cache valid therefore matters. Per-message effort helps here: Claude Fable 5.1 can switch its effort level (the setting that steers thinking depth) in the middle of a conversation, and the prompt cache is not invalidated by the change.

**Do not carry the read ratio to every model.** The $0.25 figure is 2.5% of base input, a share that applies to Claude Fable 5.1, Mythos 5.1, Fable 5.2 and Mythos 5.2. Claude Opus 5.6, Opus 5.5, Sonnet 5.6 and Sonnet 5.5 bill reads at 5%, and other models at 10%.

A different discount exists for Batch API requests, where Claude Fable 5.1 input and output are each half price.